Whether a contract gets full review or gets triaged in Anthropic's corporate-legal plugin (claude-for-legal repository) depends on an answer given during setup. Claude asks, "What's your materiality threshold for contract review? (All contracts? Above $X? Top N by revenue?)" The reply then feeds both `/diligence-issue-extraction` and `/material-contract-schedule`. This value is the materiality threshold, collected in the M&A module of the plugin's cold-start-interview skill.